A bookshop owner adds a newsletter to his month of social posts and expects to be asked to pick a graphic layout for it, as he would for an Instagram post.

In the canva-creator skill from Anthropic's small-business plugin, email rows in the posting calendar skip Canva entirely. The row's asset type is marked "Email (text)", and Claude writes the subject, preheader and body as plain prose in Stage 3, the caption-drafting stage. The skill's worked example shows a Jun 5 email row for a sample boutique's summer linen launch, and the inline output begins:

```
Subject: Linen that actually breathes
Preheader: New summer styles in — plus a small gift if you grab two.
```

The body follows as ordinary text, with a short bullet list, the offer and the owner's sign-off. The bookshop owner has no Canva template to choose for that row.